Giving Claude tools through the API involves several topics: tool functions and their schemas, the handling of message blocks, the sending of tool results, and conversations with tools that span multiple turns. Claude Academy teaches these, along with the use of several tools, fine-grained tool calling, and the text edit and web search tools, in the course "Building with the Claude API". The module to look for is "Tool use with Claude".